Real inputs with expected answers, an API key, and a Claude Console account are what you must have on hand to test a prompt on your own cases and get a number to decide from. That test is an eval. The three items are the requirements for the eval you build yourself in the Claude Academy course "Introduction to Evals," after seeing how its fictional consultancy, Meridian, built one.